A furniture retailer rewrites descriptions for its whole catalog every night. Its Java job calls Claude once per product and waits for each reply, although nobody reads the new copy until morning. The team wants a smaller bill without changing the prompts.

The Message Batches API on Claude Platform suits this job. It takes Messages API requests at `POST /v1/messages/batches` and processes them asynchronously, at 50% of standard prices. Asynchronous means that the job submits a group of requests, called a batch, and collects the answers later.

In the Java SDK, the job submits with `client.messages().batches().create(...)`, checks progress with `client.messages().batches().retrieve(batch.id())`, and reads the output with `client.messages().batches().resultsStreaming(batch.id())`. The retailer gives up an immediate reply, which an overnight job never needed, and pays half the standard price for the same requests.